Three consecutive failures to read GitHub are enough to get an automated pull request closed with a comment, after which the commits should be checked and the pull request reopened. The other trigger is late commits that fail inspection, which can happen only when the log shows "could not revoke push access". An earlier failure, "No commits between" from the `open_pull_request` tool, points to a push that failed or reached a different branch, and a push refused by the base branch shows its protection doing its job. The closing behavior is the fail-closed end-of-session recheck in Anthropic's Sentry autofix quickstart.